The `org:admin` token, a short-lived credential for managing a whole Claude Console organization, fits two kinds of caller. One is a person working at a terminal. The other is an automated job whose platform has an identity provider. A job without an identity provider, or a tool that takes only a key, is a match for a Console Admin API key instead.